"Not one word was streamed, so why didn't the backup model answer?" asks a Java developer of an auction-listing writer. Her interceptor has an empty `betas` list, and Claude's response ended at once with `stop_reason: "refusal"`.

With the client-side fallback middleware (beta), this case depends on the SDK. An empty `betas` list means that refusals carry no credit token, the value that the middleware sends with a retry. When a streamed refusal has no token and no output came before it, the TypeScript, C#, Java and Ruby SDKs hand it to the caller, while Python, Go and PHP retry it.

In Java's `BetaRefusalFallbackInterceptor`, she can restore the default beta, `fallback-credit-2026-07-01`, since every SDK retries streamed refusals that have a token. Tokenless ones still need handling in her code. Without streaming, the middleware retries every refusal, token or not.